**Q: I've written plenty of case studies, and the numbers are what matter. The draft-content skill in Anthropic's marketing plugin asks me for the metrics, doesn't it?**

A: It does. For the results section with metrics, the skill in the anthropics/knowledge-work-plugins repository tells Claude to prompt the user for data. The customer quote is a placeholder. A full case study under the skill has a title emphasizing the result, a customer overview giving industry, size and challenge, a challenge section, a solution section describing what was implemented, the results section, the quote placeholder and a call to action.